Marisol leads product for a logistics app, and her engineering manager suspects that two projects will need the same backend developers in the same weeks. She wants to see when each piece of work starts, when it ends and what overlaps.

The roadmap-update skill in the Product Management plugin (GitHub repository anthropics/knowledge-work-plugins) describes a format for this: the Timeline / Gantt view. It is a calendar-based roadmap that places items on a timeline, showing start dates, end dates and durations, which work runs in parallel, what comes in sequence and which items depend on others. That makes resource and scheduling conflicts visible, so the skill recommends it for execution planning with engineering.

Marisol should not send the same chart to customers. The skill warns that the Timeline / Gantt view is not good for communicating externally, because it creates false precision expectations.